**Claude Opus coverage for the advisor tool on Anthropic-managed Google Cloud**

Claude Opus appears in six versions on the advisor tool's model list for Claude Models on Google Cloud (Anthropic managed): Claude Opus 5.6, Claude Opus 5.5, Claude Opus 5, Claude Opus 4.8, Claude Opus 4.7 and Claude Opus 4.6. The list applies to the Messages API, where the tool is in beta. With the advisor tool, a faster executor model consults a higher-intelligence advisor model mid-generation. Claude Opus 5.6 is a Covered Model with a 30-day data retention requirement unless the organization qualifies for zero data retention.